The end of a request already made works as a cut point in keep-tail compaction, the Claude Messages API beta that summarizes older messages and resends newer ones verbatim. The compaction request contains exactly that request's `messages`, and whatever the history gained afterward becomes the tail. When thinking blocks go back to a model with preserved thinking, this cut meets the kept-thinking condition on position, though the other conditions still apply. In Python, with `sent` holding the earlier request's `messages`:

```python
older = sent
recent = history[len(sent):]
```